`idle` is the state a Managed Agents session must reach on Claude Models on Google Cloud (Anthropic managed) before it can be archived or deleted. A running session is brought there by sending it a `user.interrupt` event by itself, with no other event alongside. The order is therefore interrupt, wait for `idle`, then archive or delete. Taking away the access of the identity that created the session is no substitute, because access was checked at creation and is not checked during the run.